**What each requirement for Request higher limits contributes**

`ListAccountRateLimitIncreaseRequests` and `CreateAccountRateLimitIncreaseRequest` split one task on the Claude Console **Rate limits** page of Claude Platform on AWS. The List action authorizes seeing the **Request higher limits** button, and the Create action authorizes sending the request. The button also requires the Admin role. Both actions are account-scoped: grant them with `Resource: "*"`, because a workspace ARN does not grant them. Viewing the limits themselves needs neither action, as it bypasses IAM action checks.